**Applying several admin policies together in Claude Code**

An organization that wants its server-managed settings, its MDM policy and its managed settings files all to contribute, instead of having Claude Code select only one, can opt into combining them. Each of those admin sources takes part if it delivers a policy key, and the values are combined according to the kind of key. The Windows HKCU registry, which users can write to, does not join in. On Claude Code v2.1.242 or later, this behavior comes from setting `"managedSourcesBehavior": "merge"` in place of the default `"first-wins"`.